# Decision guide: working with tool names in the TypeScript Agent SDK

The TypeScript Agent SDK offers several ways to reason about tool names, and each fits one need.

**You want to check a name that a user entered.** Use `BUILTIN_TOOL_NAMES`, which lists Claude Code's built-in tools, together with `LEGACY_TOOL_NAME_ALIASES`. Their spellings match permission rules, hook matchers, and the `tools` and `disallowedTools` options. Both constants are alpha, require Agent SDK v0.3.301 or later, and are exported by `@anthropic-ai/claude-agent-sdk` as well as `@anthropic-ai/claude-agent-sdk/core`. A name found in neither can still be valid.

**You want the current name for an older one.** Look it up in `LEGACY_TOOL_NAME_ALIASES`, a read-only string-to-string record from earlier name to current name. `KillBash` and `KillShell` both give `TaskStop`, and `Task` gives `Agent`. Permission rules, hook matchers, and both options still accept the earlier names.

**You want to know which tools this session has.** Read the `tools` array of the session's `SDKSystemMessage`. `BUILTIN_TOOL_NAMES` can't answer this, as `TodoWrite` shows: it is listed there yet disabled by default. The session array includes MCP tools and reports the Agent tool as `Task`, so normalize it before any comparison with the constant:

```typescript
import { LEGACY_TOOL_NAME_ALIASES } from "@anthropic-ai/claude-agent-sdk";

function normalize(sessionTools: string[]): string[] {
  return sessionTools.map((name) =>
    Object.hasOwn(LEGACY_TOOL_NAME_ALIASES, name)
      ? LEGACY_TOOL_NAME_ALIASES[name]
      : name
  );
}
```

**You want Claude to have no tools at all.** Set `disallowedTools: ["*"]`. Copying `BUILTIN_TOOL_NAMES` into a deny list falls short, because the constant omits MCP tools and some built-in tools, and Claude can go on using those.